To give his recipe assistant some memory, Kofi, a hobbyist programmer, had been collecting past lines of chat as plain strings in a Python list. When he went to send them to the Anthropic API, he realised nothing marked which lines were his and which were Claude's.

The message list for the Anthropic API has a defined shape that records the speaker. Each message is a dictionary with two keys: `role`, saying who spoke, and `content`, holding the text. A person's message is `{"role": "user", "content": text}`, and one of Claude's earlier replies is `{"role": "assistant", "content": text}`. Kofi's history becomes:

```python
messages = [
    {"role": "user", "content": "Suggest a quick lentil dish"},
    {"role": "assistant", "content": "Try a red lentil soup."},
    {"role": "user", "content": "Make it spicier"},
]
```

Since the API stores no messages, he sends this complete list with every request.